**A worker agent reported a wrong result, and I'm trying to work out which tool call went sideways. The main stream only says it started, went idle and sent a message. Where's the detail?**

The main stream of a Claude Managed Agents session (beta) is the primary thread, and it is condensed on purpose. You get the coordinator's own trace, plus thread status transitions and cross-thread messages for subagents, but not each tool call a subagent makes. Take the worker's thread ID and use the per-thread endpoints:

```
GET /v1/sessions/{sid}/threads/{tid}/events
GET /v1/sessions/{sid}/threads/{tid}/stream
```

The first lists that thread's events, which suits looking back at a finished task. The second streams them, which suits watching the worker while it runs.